Going through commits by hand to record what changed in a release is tedious, yet straightforward enough that Claude can finish it without asking which commits to include or how to categorize them. You might ask for CHANGELOG.md to cover everything on the main branch after the v2.3.0 tag, sorted under Added, Changed, Fixed, and Removed, with a commit hash on every entry. Claude keeps to the format your changelog already uses. Work like this belongs in a Claude Code cloud session, where it runs on cloud infrastructure without guidance.